**The reranking prompt and `<relevant_indices>`**

The reranking prompt in the Claude Cookbook's "Retrieval augmented generation" guide (July 2, 2024) tells Claude to select only the `k` most relevant documents from a numbered list, where `k` is the number to keep. Claude is asked to output nothing but their index numbers, ordered by relevance, separated by commas and enclosed in `<relevant_indices>` XML tags. The closing lines of the Python f-string read:

```text
Output only the indices of {k} most relevant documents in order of relevance, separated by commas, enclosed in XML tags here:
<relevant_indices>put the numbers of your indices here, seeparted by commas</relevant_indices>
```